Calling a service's API directly from a Claude application leaves the developer responsible for authoring every tool definition, meaning the schemas and the functions behind them. To skip that implementation effort, the developer can connect to a server on which those schemas and functions have been defined in advance. Such a server is an MCP server, part of the Model Context Protocol (MCP).